A newsroom's investigations desk upgraded its claude.ai project from the kind that bundles chats to the kind that runs as one ongoing conversation. The script that maintains budget labels still has the old identifier in its configuration file.

That file now needs attention. The labels are project tags, which Claude Enterprise organizations can set through the Admin API (beta) by project ID. When a classic project is upgraded to the new projects experience, new work runs in the upgraded project, and that project has an ID of its own. Classic IDs begin with `claude_proj_`. IDs in the new projects experience begin with `chan_` and can be copied from the claude.ai URL, after `/project/` and before any question mark.

The developer should record the upgraded project's ID and read its tags to see what it carries. A tag counts in reports only from the time that it's set.